**Empty screen at the trailhead**

Hikers ask a trail-planning app whether a route fits before sunset, and the reply streams onto their phones from `claude-sonnet-5-5` on the Claude API. The app shows only the final answer. On questions that Claude reasons through, its code receives and ignores a run of reasoning text first, and the screen stays blank in the meantime.

The text being ignored comes from thinking, the work Claude does before it answers. Setting the thinking `display` value to `"omitted"` tells the API to send no thinking text ahead of a streamed answer, so the answer can start sooner.

The gain is in how soon a streamed answer begins. The price stays where it was, because the full thinking is billed under every `display` value, `"omitted"` included. The developer should expect a shorter wait and an unchanged invoice.